`--renew-before` defaults to `0`, which means "always renew". Left at that value, `setup renew-cert`, the MCP tunnels command on Claude Platform (research preview) that signs a new server certificate with the stored CA, reissues the certificate each time it runs. Supplying a duration adds a condition: renewal is skipped if the existing certificate has more than that duration remaining.

```bash
setup renew-cert --output dir:/path                       # always renews
setup renew-cert --output dir:/path --renew-before=720h   # may skip
```